The `advisor_20260301` tool, in beta on the Claude API, divides the writing between two models. The advisor model contributes guidance, typically 400 to 700 text tokens, or 1,400 to 1,800 tokens in total once thinking is counted. The executor model writes the full final output at its lower rate, and that division is where the savings come from. A request's top-level `max_tokens` bounds the executor alone and has no effect on the advisor's sub-inference. A cap on advisor output has to be set as `max_tokens` on the advisor tool definition.